A veterinary clinic's scheduling assistant, built on the Claude API, picks up a "book boarding kennel" action only after a pet owner mentions travel. Rewriting the tool list at that point counts as an edit under preserved thinking, which checks that the conversation before a replayed thinking block is unchanged.

Two betas handle tool changes inside the conversation, and their platform coverage differs. Defining a tool inside a message uses `inline-tools-2026-09-15`. It is documented for the Claude API, Claude Platform on AWS, Claude Models on Google Cloud (Anthropic managed) and Microsoft Foundry. Changing tools by reference uses `mid-conversation-tool-changes-2026-07-01`, documented for those four and also for Claude in Amazon Bedrock (`bedrock-mantle`) and Google Cloud Vertex AI.

On the Claude API the clinic can use either beta. A later port to Vertex AI or Bedrock would leave only by-reference changes documented.